**Q: Does Anthropic have anything for healthcare organizations? I'd heard that you can't get a BAA for Claude.**

You can. An organization can request a Business Associate Agreement (BAA) from Anthropic and execute it with Anthropic. Anthropic also offers HIPAA-ready Enterprise plans, which cover HIPAA compliance capabilities, BAA availability, and configuration for healthcare. Note the two parts: the HIPAA-ready offering is a form of the Claude Enterprise plan, and the BAA is an agreement that your organization has to request and execute. A healthcare organization evaluating Claude should look at both the HIPAA-ready Enterprise plan and the BAA process.